Searches succeed but no page ever opens: that is the symptom in a museum audio-guide builder. Its developer gave Claude both web search and web fetch and reused one allow list, `["example.com/exhibits"]`, for the two tools.

The tools read such an entry differently. Web search supports subpaths and matches whatever follows the path, so `example.com/exhibits` covers `example.com/exhibits/bronze-age`. Web fetch compares the domain only, and an entry containing a path can never match a URL it tries to fetch. Each tool therefore needs its own `allowed_domains` value in the Claude API request:

```json
[
  {"type": "web_search_20250305", "name": "web_search",
   "allowed_domains": ["example.com/exhibits"]},
  {"type": "web_fetch_20250910", "name": "web_fetch",
   "allowed_domains": ["example.com"]}
]
```

Search stays within the exhibits pages. Fetch is permitted across `example.com` and its subdomains, because a path cannot narrow it.